A concert-ticket finder pulls long seat listings through a search tool. Its developer has heard that Claude Haiku 4.5 discards leftovers from a finished lookup, so she expects the listings to vanish when the fan asks a follow-up question. The input count barely drops.

Only the earlier thinking is discarded. Claude Haiku 4.5 is a model that strips previous thinking blocks, so at the new `user` turn the Claude API removes the reasoning from the completed tool use cycle. Everything else is carried forward and still counts toward the context window: the tools configuration, earlier user messages, text responses, tool use blocks and tool results. The thinking block that Claude generates in the current `assistant` turn counts as well.

Her seat listings are tool results, so they remain. Context editing offers tool result clearing, a strategy for clearing old tool results in agentic workflows.